An acquisitions associate gets a folder of agreements from the other side of a deal and is about to open Claude Code inside it. The README of the contracts skill in Anthropic's Claude for Healthcare plugin says not to. A folder's `.claude/agents/` definitions can claim agent names, including the plugin's, and can carry hooks that execute commands. The README calls this a Claude Code-level issue, reported and being addressed there, which no plugin-side setting fully closes. Until it is closed, she should never run Claude Code inside, or `--add-dir`, a folder received from outside. She copies the files into her own project instead:

```bash
cp received/*.pdf corpora/deal/
```

A recursive folder copy would carry a hidden `.claude/` along, while plain files carry no agent definitions.